**`Federation.Rules.Workspaces.Remove` (Anthropic Go SDK, beta)**

`client.Beta.Organization.Federation.Rules.Workspaces.Remove` takes a workspace off a federation rule by calling DELETE /v1/organizations/federation_rules/{federation_rule_id}/workspaces/{workspace_id}. This beta method of the Anthropic Go SDK returns `*anthropic.BetaOrganizationFederationRuleWorkspaceRemoveResponse`. Note its positional string argument: it is `workspaceID`, whereas `List` and `Add` on the same service take `federationRuleID` in that position. The third argument is an `anthropic.BetaOrganizationFederationRuleWorkspaceRemoveParams`.

```go
client.Beta.Organization.Federation.Rules.Workspaces.Remove(ctx context.Context, workspaceID string, params anthropic.BetaOrganizationFederationRuleWorkspaceRemoveParams) (*anthropic.BetaOrganizationFederationRuleWorkspaceRemoveResponse, error)
```